**Q: My Claude API app feels slow and I have a dozen ideas for fixing it. Where do I even start?**

Sort the ideas by what each one puts at risk. Latency levers on the Claude API come in three kinds. Request and display settings, such as prompt caching and streaming, leave the model's abilities alone. Loop and output changes, such as cutting input tokens, alter what the model sees or writes. Tradeoffs, such as lowering effort or switching models, give up dollars, capability or answers to gain seconds.

If your requirements or a latency profile of your workload already point to an order, follow that. When neither does, test the kinds in the order listed: settings first, loop and output changes second, tradeoffs last. Check each change on your eval, the test set that measures answer quality.